Where the user starts is what separates Anthropic's two beta ways, announced on October 6, 2026, of using Claude with Google files. Someone who starts from an open doc, sheet, or deck gets Claude in a sidebar through the Claude for Google Workspace add-on. Someone who starts in a Claude chat and has Claude create and edit Google files from it is using the Google Docs, Sheets, and Slides connectors.